Product descriptions for an online furniture store are generated in bulk with Claude, and a few of the longer ones break off in the middle of a sentence. The developer can't tell which were cut short and which simply ended.

Three values of `stop_reason`, the Claude API response field that explains why generation stopped, separate these cases. `end_turn` means Claude finished its response naturally. `stop_sequence` means the output hit a custom stop sequence. `max_tokens` means the output ran into the request's `max_tokens` limit, and that is the value behind the truncated descriptions. The remedy is to increase the limit or to use streaming. In the TypeScript SDK, a short check flags the affected items:

```typescript
if (response.stop_reason === "max_tokens") {
  console.log("Cut off: increase max_tokens or use streaming");
}
```